**`ANTHROPIC_AUTH_TOKEN` during EFS storage setup**

`ANTHROPIC_AUTH_TOKEN` is the environment variable that carries an admin token for the Admin API calls that register keys and save buckets for Enterprise Frontier Safeguards (EFS, beta) on Google Cloud. It is needed because a Console Admin API key can't save either one. The `ant` CLI supplies the value after `ANTHROPIC_API_KEY` is unset and the admin profile is signed in:

```bash
unset ANTHROPIC_API_KEY
ant auth login --profile admin --admin
export ANTHROPIC_AUTH_TOKEN=$(ant auth print-credentials \
  --profile admin --access-token)
```

The token is short-lived, and running the `export` line again resolves a 401 error.